A plugin keeps loading though the user turned it off in `~/.claude/settings.json`. A plugin marketplace is reported as `blocked by enterprise policy`. The setting sources listed by `/status` don't include `Enterprise managed settings`, meaning the managed source never loaded. Claude Code refuses to start because `managed-settings.json` isn't valid JSON. These four are the symptoms an administrator should look for first whenever an organization's Claude Code plugin policy acts differently than expected on a machine.